**In Rust, I figured that awaiting the org member list call would give me the whole membership. Is that right, and is there any setup?**

Awaiting it returns only one page. To go through all members, use `.auto_pager()`, which fetches further pages automatically. There is also a setup step: the Admin API in the Anthropic Rust SDK requires the `admin` feature.

```bash
cargo add anthropic --features admin
```

With the feature enabled, the member list call is:

```rust
client.beta().organization().users().list(UserListParams::new().limit(10))
```

Finish that expression with `.await` for a single page, or with `.auto_pager()` to auto-page through the results. The Admin API covers organization management tasks such as members, invites and workspaces, and it is in SDK releases from August 26, 2026 on.